# Decision Guide: Which Zoom Marketplace Setting to Open

Several Zoom Team Chat failures are fixed in Zoom Marketplace, where an app's credentials, scopes and features are configured. This guide maps each symptom to its setting, as the Team Chat troubleshooting guide of the Zoom plugin for Claude, in Anthropic's knowledge-work-plugins repository, describes them.

| Symptom | Cause | Where to look |
|---|---|---|
| "Invalid client_id or client_secret" | Incorrect credentials or wrong environment | App credentials, compared with `.env` |
| "Scope not authorized" | Required scope missing | Your App → Scopes |
| "Bot JID not found" | Chatbot feature not enabled | Your App → Features |
| "Invalid webhook signature" | Secret Token mismatch | Features → Team Chat Subscriptions |
| No webhooks received | One of five checklist items | Bot Endpoint URL, slash command |

**Credentials rejected?** Make `.env` agree with Marketplace, pick the Development set instead of Production, and regenerate the Client Secret if necessary.

**Scope refused?** Add the permission, for instance `chat_message:write`, and have users re-authorize the app afterward.

**No Bot JID?** Switch **Chatbot** on. The Bot JID, the bot's identifier, then appears under **Bot Credentials**.

**Signature rejected?** The value of `ZOOM_VERIFICATION_TOKEN` must equal the Secret Token exactly, without stray spaces or characters. Logging `req.headers['x-zm-signature']` shows the signature that Zoom sent.

**Silence from Zoom?** Two items are Marketplace settings: the Bot Endpoint URL has to match the ngrok URL, and the slash command has to be configured. The other three are that `ngrok http 4000` is running, that `node server.js` is running, and that the bot is installed in the account. Entering the bot's slash command in Team Chat should then put a webhook in the server logs.